`main.cpp` in the Zoom plugin's Video SDK Linux session-join example (anthropics/knowledge-work-plugins) is organized as seven numbered steps:

1. Create the SDK object with `CreateZoomVideoSDKObj()`.
2. Call `initialize(init_params)`.
3. Register the event delegate with `addListener(delegate)`.
4. Fill in a `ZoomVideoSDKSessionContext`.
5. Call `joinSession(session_context)`.
6. Run the GLib main loop.
7. Clean up.

The delegate is a `BotDelegate`, the example's class that receives SDK callbacks such as `onSessionJoin`. It is registered before the join call.